So that a Canva Pro or Teams owner does not get designs built on a wrongly guessed template, the choice of template is left to the owner. Claude presents the templates from the owner's Canva library that could fit and ends with the question "Which one should I use?" One worked example offers three options for feed posts: Square Post - Blue (last edited March 2026), Summer Promo - Green (last edited April 2026) and Product Feature Card (last edited Jan 2026). This ask-first rule belongs to canva-creator, a skill in Anthropic's Small Business plugin, published in the anthropics/knowledge-work-plugins repository.